**Q: Quick check on my understanding. If Anthropic's Terraform provider reports one of our roles as built-in, even our admins can't edit or remove it, correct?**

Correct. The `anthropic_beta_rbac_role` data source in the Anthropic Terraform provider describes each RBAC (role-based access control) Role through its `source` attribute, which has two nested read-only attributes. `source.built_in` marks a role that Anthropic provisions, and the organization's administrators cannot change or delete such a role. `source.custom` marks a role that the organization's administrators can both change and delete.

An administrator who wants to modify or remove a role can therefore do so when the role is `custom`, but not when it is `built_in`. More values of `type` may be added, so a role that is not `built_in` should not be assumed to be `custom`.